# Questions and answers: `thinking` and `output_config.effort` for Claude API agents

**Which setting hands the decision about thinking to Claude?**
Adaptive thinking does. Add `thinking: {type: "adaptive"}` to a Claude API request when Claude, rather than your code, should settle when to think and how much.

**Do I have to pick a number of thinking tokens?**
No. Adaptive thinking has no token budget to tune, because Claude works out a suitable depth for each request.

**What happens in an agent loop with many tool calls?**
Claude interleaves its thinking between the tool calls automatically, so it can think after one tool result arrives and before it issues the next call.

**Is effort the same thing under another name?**
It is a separate parameter, written `output_config: {effort: ...}`. Effort moves the balance between how thorough Claude is and how economically it spends tokens.

**What will I see if I turn effort down?**
Three things change. The agent makes fewer tool calls and consolidates its work into them, it writes less preamble, and its confirmations become terser.

**Which effort value should I choose?**
`medium` is often a favorable balance, which makes it a sensible first value to try. Choose `max` when correctness matters more than cost. "Often" is not "always", so the choice depends on what a wrong answer costs in your task.

**What do the settings look like?**
These fragments show each parameter as it appears in a JSON request body:

```json
{"thinking": {"type": "adaptive"}}
```

```json
{"output_config": {"effort": "medium"}}
```

Confirm that the model you call supports a parameter before you depend on it.